**Why a custom collector for Office agents shows traces but no metrics**

An organization that points Office agents (Claude's Microsoft Office add-in) at its own OpenTelemetry collector will find traces there and no metrics. To recover the counter signals, it reads span events, because each increment of a counter is also recorded as an event on whichever span is active. The counters themselves go solely to Anthropic under the `office_agent.*` namespace. This applies to custom collectors in both Claude Enterprise organizations and direct-provider deployments on Amazon Bedrock, Google Vertex AI, or a gateway.